The MCP SDKs, the software development kits for the Model Context Protocol, had recently passed 300 million downloads a month when Anthropic reported on adoption on April 22, 2026. The figure had been 100 million at the start of the year. Anthropic also said its directory held over 200 MCP servers, that millions of people used MCP with Claude every day, and that the protocol underpinned much of what it had shipped recently, including Claude Cowork, Claude Managed Agents, and channels in Claude Code.